Marcus has inherited a spend dashboard from a colleague who left. Its parser keeps the list of cost rows and discards everything else in the reply, so he cannot tell how fresh the numbers are or whether rows are missing.

The dashboard reads the legacy Get Per-User Cost endpoint, `GET /v1/organizations/analytics/user_cost_report`, which serves Claude Enterprise organizations through an API key with the `read:analytics` scope. The response has five top-level fields, and his parser should keep all of them:

- `data`: the cost rows for this page.
- `data_refreshed_at`: the timestamp of the export that served the response, or null.
- `has_more`: whether another page is available.
- `next_page`: the cursor to pass as `page`, or null.
- `organization_id`: the ID of the organization.

With these, Marcus can show freshness and fetch the remaining pages. If he starts a new integration, he should use `GET /v1/organizations/analytics/cost` in the Usage and Cost Analytics API.